An application can tell the Claude Messages API which of its users a request is associated with, and Anthropic may use that identifier to help detect abuse. Names, email addresses, phone numbers and similar identifying details do not belong in it; an opaque value such as a hash or a UUID does. The limit is 512 characters. The place for this value is `user_id` inside the optional `metadata` object:

```json
{"metadata": {"user_id": "9d1e6f04c2b74a83"}}
```